A construction project lead asks Claude to help with his week but isn't sure what the request should contain. A weekly-planning request in the Claude app should state three things: which dates to analyze, where to search, and what format the output document should take.

His calendar and mail are in Outlook, which Claude reaches through the Microsoft 365 connector, so he could write:

"Help me plan October 21-25. Using my M365 connector, look at my Outlook calendar for meetings that need prep and my Outlook inbox for emails I need to handle. Create an overview document of my must-dos, daily structure, remaining preparation, deep work blocks, and email triage of high-priority vs can-wait."

The first sentence sets the dates, the second names the places to search, and the third describes the document.